**Can "don't nitpick" in a review prompt make Claude Sonnet 5 drop real bugs?**

*Our prompt has said "be conservative" and "don't nitpick" forever, and older models still flagged the small stuff. I figured those lines were harmless.*

They may carry more weight now. Claude Sonnet 5 might obey code-review instructions like "only report high-severity issues," "be conservative," or "don't nitpick" more faithfully than earlier models did. The investigation can be just as thorough, and the model can identify the bugs. It might then stay silent about any finding that it judges to fall under the bar you set. What you see is equal depth of investigation with fewer investigations turning into reported findings, and lower-severity bugs are the ones most affected.